# Decision guide: authentication and server names in the MCP Registry

A publisher's authentication method for the MCP Registry and the name of their Model Context Protocol (MCP) server have to be chosen together. With any method, the Registry verifies that you control the namespace in the `name` property of `server.json`. The Registry is in preview, and breaking changes or data resets may occur before general availability.

**Is a name based on your GitHub username acceptable?** Use GitHub-based authentication through the `mcp-publisher` CLI:

```bash
mcp-publisher login github
```

This choice fixes the start of the name as `io.github.your-username/`. A user called `my-username` could publish `io.github.my-username/weather`. A name without that prefix is rejected with "You do not have permission to publish this server".

**Do you want your own domain in the prefix?** GitHub is one of several supported methods. DNS authentication is the one to look at here, because it enables custom domains for server name prefixes.

**Would you rather not publish by hand?** Publishing to the MCP Registry can be automated with GitHub Actions.

**Did a login stop working?** The error "Invalid or expired Registry JWT token" calls for re-authentication. GitHub users run `mcp-publisher login github` again and complete the device authorization prompt.

| Need or symptom | Choice |
| - | - |
| Name under `io.github.your-username/` | GitHub authentication |
| Custom domain as the name prefix | DNS authentication |
| Automated publishing | GitHub Actions |
| Invalid or expired token after a GitHub login | `mcp-publisher login github` |